"There may be a race somewhere in this module" gives a lead agent little to check against the code. A concurrency reviewer subagent in Claude Managed Agents (beta) can be held to a stricter format: each bug is located as file:line, explained through the interleaving that triggers it and paired with a suggested fix. A review with no findings says so plainly, and files outside the assignment are left alone. All of these rules are written into the reviewer agent's own `system` prompt.